A nonprofit's program director is sharing a Claude add-on with partner organizations. Its instructions say `~~chat` where a product name would normally go, and he expects recipients to ask what that means and which tools fit.

For a Claude Cowork plugin that uses such tool categories, the create-cowork-plugin skill in Anthropic's knowledge-work-plugins repository calls for a `CONNECTORS.md` file at the plugin root. The template explains that `~~category` is a placeholder for whatever tool the user connects in that category, and that plugins are tool-agnostic, describing workflows by category rather than by specific product. It then lists the connectors in a table:

```markdown
| Category | Placeholder | Options |
| --- | --- | --- |
| Chat | `~~chat` | Slack, Microsoft Teams, Discord |
| Project tracker | `~~project tracker` | Linear, Asana, Jira |
```

A partner using Microsoft Teams can read the first row and see that `~~chat` stands for its own chat tool.